**I'm new to Claude Cowork and figured I'd stick to quick little chores. Isn't that what the Zapier folks recommend?**

Matt Brown, Zapier's Senior Manager of Influencer Marketing, advises the opposite. He told Anthropic that anyone starting out should "stop using it for tasks you can already do in five minutes" and should instead bring Cowork the messy, technical problems they have been putting off because those seemed to need an engineer. Brown does delegate routine work too. He hands over inbox triage, meaning classification, drafts and archiving, and has extended that to multi-step tasks such as validating YouTube descriptions and submitting creator forms. He said the real shift is bigger than those tasks.